An application that asks Claude ten separate questions about one report does not need to attach the report ten times. It can send the report to Anthropic's secure storage in a single upload, keep the unique `file_id` that comes back, and point each of the ten Claude API requests at that ID. The feature that provides this create-once, use-many-times workflow is the Files API.